When a local edit and the stored content disagree on a self-hosted Claude Managed Agents sandbox, the conflict resolves in favor of the memory store, the public beta collection of text files shared across sessions. A related effect is delay, since a write stays invisible to other sessions until the next sync. Both behaviors come from how `self_hosted` environments handle memory: the files at `/mnt/memory/<store-name>/` are a downloaded copy that the SDK worker reconciles periodically, which makes them a synced local copy instead of a live mount.